Starting a Claude Managed Agents (beta) session requires an agent ID, and in C# that ID comes from the object returned when the agent is created. Creation bundles a name, a system prompt, a list of tools and a model choice such as `claude-opus-5-6`, wrapped in `BetaManagedAgentsModelConfigParams`. The method is `client.Beta.Agents.Create`; run it during setup and store the ID, since agents are persistent.

```csharp
var agent = await client.Beta.Agents.Create(new()
{
    Name = "Coding Assistant",
    System = "You are a helpful coding assistant.",
    Model = new BetaManagedAgentsModelConfigParams { ID = "claude-opus-5-6" },
    Tools = [toolset], // agent toolset configured beforehand
});
Console.WriteLine(agent.ID);
```